**Q: Will `vcrpy` and OpenTelemetry still see my Claude API traffic once I'm on version 1 of the Python SDK? They hook into `httpx`, as far as I know.**

They need help, because the `anthropic` Python SDK 1.x sends requests through `httpx2`, the maintained fork of `httpx`, while those tools patch `httpx`. The fix is an alias, called at the top of your application's entry point:

```python
import httpx2

httpx2.alias_httpx()
```

The alias covers instrumentation and mocking libraries that patch `httpx`, including `vcrpy`, OpenTelemetry, Sentry, `respx` and `pytest-httpx`. It also serves as the alternative to rewriting your own `httpx` imports one by one. Choosing between import edits and the alias is a project decision, and the alias is meant for an application's entry point. Because this code imports `httpx2` directly, declare `httpx2>=2.0` as a dependency.